Each spring, a parking-app company purges anything in its cloud accounts that looks abandoned. This year's list includes old files in the Amazon S3 bucket that one of its Claude workspaces writes to.

Those files should come off the list. The bucket serves as customer-owned storage for Enterprise Frontier Safeguards (EFS, in beta), and objects that Anthropic writes there are to be left as they are. While a workspace uses the bucket, that includes leftovers under `slab/`, `slab-manifest/`, and `media/`, which no lifecycle rule in the setup files deletes.

If the company can't keep the leftovers, it should contact its Anthropic account team. The exception is when it is deleting the bucket's storage destination. On Claude Platform, that procedure has its own step for deleting what remains in `slab/` and `media/`, a few days after the last data's retention period ends.